**Claude Haiku 3 and Claude Haiku 3.5 had different IDs with dates on the end. Does each map to its own dated Claude Haiku 5.5 ID?**

All of them map to one value, `claude-haiku-5-5`. On the Claude API, put it in place of:

- `claude-3-5-haiku-20241022` (Claude Haiku 3.5)
- `claude-3-5-haiku-latest` (the alias for Claude Haiku 3.5)
- `claude-3-haiku-20240307` (Claude Haiku 3)

A Messages API request body then looks like this:

```json
{
  "model": "claude-haiku-5-5",
  "max_tokens": 16000,
  "messages": [{ "role": "user", "content": "..." }]
}
```

On Amazon Bedrock, use the Claude Haiku 5.5 ID for that platform. The ID swap is one step of several, since the move also includes the Claude Haiku 4.5 migration changes and the tool version, stop reason, and prompt updates for older Haiku models.